"Retrieval-augmented generation using Pinecone" is a Claude Cookbook notebook by Alex Albert, published on February 18, 2024. It demonstrates how to connect Claude with data stored in a Pinecone vector database. The technique it teaches is retrieval-augmented generation (RAG), in which relevant information is first retrieved from the database and Claude then uses it to answer a question. The notebook also covers semantic search: a natural language question is embedded and matched against stored text with similar meaning. Its code is written in Python.